Thinking frequency, output token count, latency, and the quality of the answers are the four measures that tell a Claude API developer whether a new effort level or a new prompt line is ready for production. They are compared between two runs of the same requests: a baseline run and a run that includes the change. This with-and-without test is the recommended step before shipping any adjustment to adaptive thinking, where Claude sets its own amount of reasoning per request.